**Testing tool use without a pricing backend**

No quoting service has to exist for Anthropic's Python insurance chatbot to exercise tool use with the Claude API. A stub stands in for the endpoint or database lookup, simulating a 1-second delay and answering with a fixed premium of 100 USD per month whatever the inputs:

```python
time.sleep(1)
return 100
```

Those two lines are the working body of `get_quote(make, model, year, mileage, driver_age)`. The function is stored next to `MODEL = "claude-opus-5-6"` and the `TOOLS` list of tool definitions in the file `config.py`.